**Q: Can you show me a complete, well-written docstring for an MCP tool?**

Here is one for `find_available_rooms`, a tool on a meeting-room booking server. In the MCP Python SDK, the docstring becomes the description that Claude reads.

```python
"""Find rooms that are available for one hour and seat enough people.

Use this tool to get a valid room ID before calling book_room.
Do not use this tool to see who booked a room.
It returns each room's ID, name, and seat count but no equipment details.
"""
```

The first sentence states the job. The second and third say when to use the tool and when not to. The last one names a limit. Asked for a room with a projector, Claude can now list available rooms and explain that the tool doesn't show which ones have projectors.